A graduate student writing a paper on design software wanted a real example of an AI assistant used by a very large audience, one that people talk to rather than click through menus to operate. She also needed to know which company's model sat underneath it, so that she could cite the example accurately.

Canva AI fit her needs. The description of a Code w/ Claude 2026 session calls Canva AI "a fully agentic, conversational platform serving tens of millions of users a month, leveraging Claude." That one sentence gave her three points: the platform is fully agentic and conversational, it uses Claude, and its monthly audience is in the tens of millions. In her paper she attributed the figure to that session description and kept the wording "tens of millions of users a month" rather than converting it to a precise number.